**Q: I want Claude to compare two charts and zoom into either one. How does the tool know which picture is meant?**

The zoom tool in the Claude Cookbook recipe takes an optional `image_index` parameter: 0 for the first image, 1 for the second, and so on. In the Python version, the SDK's `@beta_tool` decorator builds the schema from the function's signature and docstring. The signature looks like this:

```python
@beta_tool
def zoom(x1: int, y1: int, x2: int, y2: int, image_index: int = 0) -> list:
```

The recipe's own helper, `ask_with_zoom_tool()`, sends the images and the question to Claude and runs the tool loop. It accepts either one image or a list:

```python
ask_with_zoom_tool([chart_image, other_chart], "Which of the two charts has more categories?")
```

When the index is out of range, the tool returns an error message as text rather than a crop.